A restaurant group's operations lead wrote several pages of flowing prose on how to prepare the weekly supplier order. The rule that matters most sits near the end. The instructions load, but Claude doesn't follow them.

Anthropic's "The Complete Guide to Building Skills for Claude" lists verbose instructions and buried instructions among the common causes when a skill loads but isn't followed. Each has three remedies.

For instructions that are too verbose:

- Keep instructions concise.
- Use bullet points and numbered lists.
- Move detailed reference to separate files.

For instructions that are buried:

- Put critical instructions at the top.
- Use `## Important` or `## Critical` headers.
- Repeat key points if needed.

The operations lead turns his paragraphs into numbered steps and moves the long supplier tables into separate files. He lifts the key rule to the top of SKILL.md, the skill's main file, under a `## Critical` header.